Consider an overnight batch job, written in Go, that drives a Claude Managed Agents session while everyone is asleep. Partway through, a tool call pauses for approval, and the program's event-streaming loop has to respond. Since nobody is watching, the correct response is `deny`. Approving each paused call with a blanket `allow` is something the code must never do. Such pauses come from the toolset's `auto` permission policy, which the Go SDK supports from version 1.72.0.